Two tools divide the work of bringing Oxford Economics material into Claude: one handles written, report-grounded answers and the other handles numerical figures. The narrative tool is called EconomicAnalysis and the numerical one is called EconomicData. Both come with the Oxford Economics MCP connector, which appears as a plugin in the Claude marketplace.